# Design note: privileged scopes in Workload Identity Federation

On Claude Platform, a Workload Identity Federation rule mints access tokens that act as a target service account. Two settings bound each token: the rule's `oauth_scope` and the account's `organization_role`, which is `developer` or `admin`. The role decides which scopes the rule is allowed to grant. The scope caps the token, and what the token can actually do is the overlap of the two. For instance, pairing an `admin` account with a `workspace:developer` rule produces Claude API access in that rule's workspace and nothing more.

**`org:admin`.** A rule granting this scope has to target an account with `organization_role=admin`. The token gets full Admin API access, for example to organization members, invites, workspaces and API keys, with a few requests excepted. Its power over federation settings is limited in two ways. The only rules it can create or modify are those scoped to `workspace:developer` or `workspace:inference`. An issuer that backs a rule with any other scope is one it cannot update.

**`flagged_messages:read`.** This scope allows calls to the Safety Cases API endpoint for reading a flagged message from any workspace in the organization. The rule has three requirements:

- Its service account holds the `admin` organization role.
- An organization admin creates it in the Claude Console.
- Editing it, or changing its issuer's signing keys, is reserved for an organization admin.

**Consequence for automation.** A provisioning job that holds an `org:admin` token can manage developer and inference rules. Plan for an organization admin to create and maintain any `flagged_messages:read` rule.